# Troubleshooting: Claude Managed Agents self-hosted sandboxes on the GKE add-on

On the GKE add-on, the `cma-dispatcher` pod (which hands sessions to sandbox pods) identifies each sandbox by a nonce, a random value made for that sandbox alone. Several behaviors that look like faults follow from this design.

**The sandbox pod has no service-account token.**
This is expected. The add-on's admission policy bans every kubelet-issued credential in a sandbox pod. The dispatcher therefore creates the sandbox itself and puts the nonce in a Secret that only the pod's `fetch` container reads.

**A valid nonce is refused when sent from somewhere else.**
The dispatcher accepts a nonce only from the address of that sandbox's running pod. Repetition is not the cause: while the sandbox exists, the nonce is accepted as often as it is presented.

**Nonces stopped working after the dispatcher restarted.**
Nonces are kept in memory only, so a restarted dispatcher accepts none of the earlier ones. Before it hands work to an existing sandbox, it gives that sandbox a new nonce or replaces the sandbox. Seeing a sandbox replaced after a restart fits this behavior.

**The nonce can't be found from the `worker` container.**
The `worker` container, which runs `ant beta:worker run` for one session on a `/workspace` volume as another user, holds neither the nonce nor a service-account token.

**One sandbox disappeared after its worker exited, and another stayed.**
The dispatcher acts on the state of the session. It deletes the sandbox when the session is over and suspends it in every other case.